A freelance developer wrote a skill for her own use and called it `claude-ai`. After updating to Claude Code 2.1.282, she found that it stopped loading, and she began planning to rename it and fix every reference.

The rename is unnecessary. Version 2.1.282 had reserved the `claude-ai` name, and Claude Code 2.1.283 (September 25, 2026) reverted that reservation. Skills, commands and workflows with the name loaded again, and so did MCP servers' skills and prompts named that way. Permission rules written like this went back to being ordinary prefix rules:

```
Skill(claude-ai:*)
```

She runs `claude --version` to see what she has installed. If it still reports 2.1.282, moving to 2.1.283 or later brings her skill back under its original name.